**The `us.` prefix in Amazon Bedrock model IDs**

`us.` is an example of a cross-region inference profile prefix, which Amazon Bedrock model IDs include when you pass them to the Claude Code GitHub Action. It sits at the front of the ID given to `--model` in `claude_args`:

```yaml
claude_args: '--model us.anthropic.claude-sonnet-4-6'
```

The prefix stands for a region group, so use the one for the group where you granted model access. A cross-region inference profile needs that access granted in every region of its region group.